**Q: Claude Fable 5.1 is making independent tool calls one per turn in my agent loop. Worse answers?**

No, answer quality isn't affected. The penalty is efficiency: every extra turn costs tokens, a round trip to the Claude API, and wall-clock time. If three independent file reads arrive across three turns where one parallel response would have covered them, you pay those costs for two additional turns.

With Claude Fable 5.1, this pattern can appear in coding and computer-use loops, where the task implies the next calls without naming them. Treat it as a latency and cost matter. A one-sentence instruction at the end of the current request, asking the model to request everything that doesn't depend on another result in one response, addresses it.